Saved logins in Claude, which let Claude sign in to websites for you, are only available while you're in the US. If you travel, you won't see them or be able to manage them until you're back. Scheduled tasks that you already approved keep signing in while you're away. To stop one, delete the task or log out of all devices. The feature is in beta and rolling out gradually on Pro, Max, and Ultra plans.